Joon-ho manages a product team that runs a research agent and a ticket-triage agent on Claude Managed Agents. His director asks which of the two is more expensive, and he has been estimating from session logs. The Claude API's Get Cost By Dimension endpoint gives the figure directly when grouped by agent:

```http
GET /v1/organizations/analytics/cost?starting_at=2026-09-01T00:00:00Z&group_by[]=agent_id
anthropic-beta: analytics-usage-cost-2026-08-24
```

The header is required because the endpoint is in beta. In each row, `group.agent_id` names the Claude Managed Agents agent whose session incurred the usage. It is populated only when `agent_id` is in `group_by[]`, and it is null for usage outside a managed session. The null row therefore holds the organization's other spend and does not represent a third agent. To see only his two agents, Joon-ho adds their IDs with the `agent_ids[]` filter.